**Q: Do I need to buy an eval platform before I can start testing my prompts for Claude?**

No. Prompt evaluation workflows can be assembled in many different ways, and both open source and paid tools are available. The Claude Academy course on Claude with Amazon Bedrock concentrates on the core process, because understanding it lets you start small and scale up as needed.

That core process is to draft a prompt, build a dataset of sample inputs, send each completed prompt to Claude, score the responses with a grader, and then revise the prompt and run it again. A simple implementation of those steps is enough to begin. You can gradually add more sophisticated evaluation criteria as your needs grow.